CloudTrail, Cloud Audit Logs, and Azure Monitor are the cloud key management service (KMS) audit logs that record Anthropic's use of an organization's key under customer-managed encryption keys (CMEK). They should not be read as a list of individual reads. Keys are cached for short periods during operation, so one human view of content by Anthropic personnel does not necessarily produce its own KMS decryption entry. The per-access record comes from Access Transparency instead.